To move a Messages API runtime of Claude Commerce Agents off the default Anthropic API, a deployment hands the agent a different client. An in-house gateway needs a client built with its address and token:

```python
AsyncAnthropic(base_url=..., auth_token=...)
```

Microsoft Foundry uses `AsyncAnthropicFoundry`, GCP Vertex AI uses `AsyncAnthropicVertex`, and AWS Bedrock accepts either `AsyncAnthropicBedrock` or `AsyncAnthropicBedrockMantle`. Whichever one is chosen goes in through `client=` on the agent.